Every space in Claude Tag, whether a channel or a DM, supports the basics of what Claude can do. Three things differ from one place to another: who else is in the work, which tools Claude can use, and where Claude keeps what it learns. Those differences are what make the choice of place matter.